A marathon coaching app answers "how has my pace changed since spring?" by handing Claude every logged run, one tool call per week of training. Thousands of split times pile up in the conversation, and Claude then averages them itself.

Programmatic tool calling on the Claude API fits here. Claude writes code that calls the app's tool inside a code execution container (`code_execution_20260120` or later), and tokens drop in three ways. First, the results of those calls are not added to Claude's context; only the final code output is. Second, filtering, aggregation and other transformations happen in code, so averaging the splits consumes no model tokens. Third, many calls in one code execution carry less overhead than separate model turns.

To enable it, the developer includes the code execution tool and lists its version in the run-history tool's `allowed_callers` field.